**`invites.delete()` and accepted invites**

`client.beta.organization.invites.delete(invite.id)` deletes an invite to a Claude Console organization through the Admin API (Python SDK, `anthropic>=1.1.0`). For an invite that has been accepted it returns a 400, because that person is already a member. Retrieve the invite first and delete it only when its `status` is `"pending"`; someone who has joined is offboarded with `users.remove()` instead.

```python
if client.beta.organization.invites.retrieve(invite.id).status == "pending":
    client.beta.organization.invites.delete(invite.id)
else:
    print(f"{invite.email} joined the organization, offboard them with users.remove()")
```